An online furniture retailer's support team lives in Slack, and agents keep asking an engineer to look up invoices in the company's billing API. The engineer wants Claude to do those lookups in the support channel, and wants the platform team's scripts, which already manage secrets, to look after the key.

A Claude Tag Bundle fits this. A Bundle can hold credentials for outside services, such as a billing API, so that Claude can work with those services from Slack. The Claude Tag API, a beta available to Claude Enterprise organizations only, lets the retailer's own systems add those credentials and rotate their secrets.

The platform team adds a credential for the billing host to a Bundle and attaches the Bundle to the support channel. When the billing key changes, the same scripts send the new secret through the Claude Tag API.